Terraform is paused at `Enter a value:`, and an engineer for a museum audio-guide product sees a resource count that differs from the one a teammate mentioned. He is applying `customer-bucket-setup-gcs.tf` for the first time.

That file, from the Claude Console, builds the Google Cloud Storage bucket for customer-owned storage in Enterprise Frontier Safeguards (beta), where a workspace's Sealed Safety Data stays in your own cloud account. On a first apply, exactly one summary justifies typing `yes`:

```
Plan: 42 to add, 0 to change, 0 to destroy.
```

For any other plan, he should do the following:

1. Type `no`.
2. Download the file again, overwriting the old copy.
3. Run `terraform init` and then `terraform apply` once more.
4. Check the new plan. If it still doesn't match, contact the Anthropic account team.